Shift managers at a restaurant group can't open new scheduling sessions or continue old ones. The scheduling agent runs on self-hosted Claude Managed Agents on Google Kubernetes Engine (GKE), and the cluster reached 1.37.2-gke.1325000 before the Agent Sandbox move from `v1alpha1` to `v1beta1` was done. The dispatcher, which assigns sandbox pods to sessions, logs `failed to convert object version`.

The cause is a resource type that still records `v1alpha1` as a stored version. Until that changes, sandboxes neither start nor resume. Step 5 of the move corrects the record, once per cluster:

```bash
kubectl patch crd sandboxes.agents.x-k8s.io --subresource=status \
  --type=merge -p '{"status":{"storedVersions":["v1beta1"]}}'
kubectl patch crd sandboxclaims.extensions.agents.x-k8s.io --subresource=status \
  --type=merge -p '{"status":{"storedVersions":["v1beta1"]}}'
kubectl patch crd sandboxtemplates.extensions.agents.x-k8s.io --subresource=status \
  --type=merge -p '{"status":{"storedVersions":["v1beta1"]}}'
kubectl patch crd sandboxwarmpools.extensions.agents.x-k8s.io --subresource=status \
  --type=merge -p '{"status":{"storedVersions":["v1beta1"]}}'
```

These patches could leave every object of a type unreadable. Contact Google Cloud support before running them, with one exception: step 4, which stores every object as `v1beta1`, already patched all objects on 1.36.3-gke.1767000 or a later 1.36 version.